Three situations leave an OpenTelemetry collector with no record from Claude Desktop about the EDR (endpoint detection and response) sensor install, not even a failed event. Claude's virtual machine may have failed to start, the package path key may be unset, or that key's name may be misspelled in the managed configuration. The name to check is `workspaceVmEdrPackagePath`, or `coworkEDRIntegration` on versions before Claude Desktop 19.28495.0.